Replacing the goal, in the math-proof plugin's siege skill, is what the judge sub-agent does when the goal turns out false, ill-posed or already known. It also applies when the goal is narrower than, or different from, the claim the problem itself poses; the posed claim then becomes the goal, even if the narrower statement was already PROVED. The procedure in the claims ledger has three parts: RETRACT the old [GOAL] line, re-enter what it proved as an ordinary untagged PROVED line if it was proved and the proof stands, and write the new [GOAL] line.